Mode 5 (Export) of the integration-management skill, in Anthropic's corporate-legal plugin, outputs the post-closing integration tracker as a flat CSV or a markdown table. The command is:

```
/corporate-legal:integration-management --export [--format csv|table] [--section all|consents|contracts|workplan]
```

The `--format` flag chooses between `csv` and `table`, and `--section` chooses `all`, `consents`, `contracts` or `workplan`. The default is all sections in CSV.